**An example `attachment` block from an Inference hooks prompt frame**

`attachment` blocks represent attached files in the prompt frame that Anthropic posts to a Claude Enterprise organization's AI security server:

```json
{
  "type": "attachment",
  "file_name": "q2-report.txt",
  "media_type": "text/plain",
  "size_bytes": null,
  "text": "Q2 revenue grew 14% quarter over quarter..."
}
```

`text` holds extracted document text, an audio transcript, or link metadata when available. Raw attachment bytes are never part of a prompt frame. For an image, `file_name` and `text` are both `null`.